A critical assumption with no clear path to resolution can be a problem even when it scores below the top of the risk scale. Consider a project that assumes the key uremic toxins causing the effects can be determined. The assumption rates 4 out of 5, where 5 means very unlikely, and the timeline for testing it is unknown. This case is the chronic kidney disease bacterial therapy example in Risk Assessment and Assumption Analysis, Skill 2 of the scientific-problem-selection skill in Anthropic's bio-research plugin.